**A teammate sent me a cURL snippet for Claude's Messages API that uses `x-api-key`. I authenticate through `ant auth login`. What do I change?**

Swap a single header. Remove `x-api-key` and send the access token from your `ant` CLI sign-in as a bearer token. The command `ant auth print-credentials --access-token` supplies that token, and shell substitution drops it into the `Authorization` header:

```bash
curl https://api.anthropic.com/v1/messages \
  -H "content-type: application/json" \
  -H "Authorization: Bearer $(ant auth print-credentials --access-token)" \
  -H "anthropic-version: 2026-10-21" \
  -d '{
    "model": "claude-opus-5-6",
    "max_tokens": 1000,
    "messages": [
      {"role": "user", "content": "Explain tides in one paragraph."}
    ]
  }'
```

Everything else in your teammate's snippet can stay: the `POST` to `https://api.anthropic.com/v1/messages`, `content-type: application/json`, `anthropic-version: 2026-10-21` and the JSON body.